**Q: Which Server Card fields does MCP Inspector check against my server's info? Mine say "Not compared, not reported by the server".**

Six fields of the Server Card, the JSON document describing a remote MCP server, are compared with the connected server's `serverInfo`: `name`, `version`, `title`, `websiteUrl`, `description` and `icons`. The results appear in the Server Card section of **Connection Info** in the web client, since Inspector 2.21.0, for Streamable HTTP and SSE connections.

The message you see means that your server left out `serverInfo`, which a modern-era server may do. With no live values to compare against, the Inspector lists those fields as "Not compared, not reported by the server" and does not grade them.